**Q: I've taught for twenty years and I'm wary of one-size-fits-all curricula. Does the Teaching AI Fluency course prescribe a single sequence for presenting the framework to students?**

It doesn't. Teaching AI Fluency, a Claude Academy course for faculty and instructional designers, names four approaches to teaching the AI Fluency Framework: linear, non-linear, focused, and loop-based. One of its learning outcomes is that you can select one of these approaches and adapt it for your students and your context. The framework in question is the 4D AI Fluency Framework, covering Delegation, Description, Discernment and Diligence, and the choice of how to present it rests with you as the instructor.